**Q: We disabled Auto mode in Claude Desktop, so no command review requests go to the Claude API anymore, right?**

That's not the case in Claude Desktop 19.28495.1 or later when the Claude API is the inference provider. A session in the Claude tab in **Manual** mode asks the Claude API to review Claude's shell commands and the sub-agents that Claude starts, even where `autoModeEnabled` (the **Allow Auto mode** setting) is `false`. The review also covers a scheduled task's runs and any chat where advanced file analysis is on.

Each request from such a session describes the session, including details such as folder paths and a user name. A flagged command doesn't run, and nobody is asked about it. No Claude Desktop setting turns the review off.